**Structured outputs: JSON can arrive before the work is done**

Structured outputs are supported with async tools in the Claude Messages API, with one caution. Claude can end its turn while a call is still running, so a JSON response isn't always the final answer. There are two ways to handle this. Add a field to your schema that says whether the work has finished, or look at your own running calls before accepting the response as final. With a field that you named `finished`, an interim response might read:

```json
{"finished": false, "summary": "The report is still being generated."}
```